# Review Checklist for a Claude Code Action v1.0 Workflow File

When reviewing a workflow that calls `anthropics/claude-code-action@v1`, the GitHub action known as Claude Code Action, search the file for the following inputs and flags.

- [ ] **Is `direct_prompt` still present?** This v0.x input is deprecated in v1.0, and `prompt` takes its place.
- [ ] **Is `custom_instructions` still present?** It is deprecated in v1.0 as well. Its text belongs in `claude_args`, passed with `--append-system-prompt`.
- [ ] **Does `claude_args` contain `--system-prompt`?** Confirm that the author intended it. That flag replaces the default system prompt entirely, whereas `--append-system-prompt` keeps the default and appends to it. Only the appending flag matches what `custom_instructions` did in v0.
- [ ] **Is `use_sticky_comment` combined with a custom `github_token`?** The sticky comment feature only works with claude[bot] authentication, which is the action's built-in authentication. With a custom `github_token`, sticky comments won't update properly, because they expect the claude[bot] username.

A file that passes the first three checks expresses a security-focused review in the v1.0 form:

```yaml
prompt: "Review this PR"
claude_args: |
  --append-system-prompt "Focus on security"
```

The v0.x equivalent that it replaces used the two deprecated inputs:

```yaml
direct_prompt: "Review this PR"
custom_instructions: "Focus on security"
```